**Giving a workshop tool its API key**

A Python tool that calls a real service, such as a knowledge-base search, needs that service's key at run time. Tool code fetches it from the environment, for instance when building a request header:

```python
headers={"Authorization": f"Bearer {os.environ['KB_API_KEY']}"}
```

The variable is available because `agent_base.py` in the Claude Agent SDK workshop (`anthropics/agent-sdk-workshop`) calls `load_dotenv()`, which loads every entry of one secrets file. Add a line like `KB_API_KEY=your-kb-key` beside `ANTHROPIC_API_KEY` in that file, which is named `.env`.